**From a production problem back to planning**

Watching production for bugs is traditionally a human job. In the AI-native software development lifecycle (SDLC), agents keep watch over live deployments instead. When a control band is breached, the breach gets a diagnosis and re-enters the loop as a fresh `intent.md`, the same kind of file that the Plan stage produces. Claude Academy's AI-native SDLC playbook calls this stage Maintain.